**If I split work and personal stuff into different conversations in Claude Duet, will each one start from scratch?**

No. Claude Duet gives you one main thread that stays in one place, so it picks up where you left off. When you want to keep topics apart, you can start separate channels, and those channels all share the same memory. A channel for one subject and a channel for another are therefore drawing on the same remembered information. Claude Duet is a research preview for invited users on Pro, Max, and Ultra plans in the US, India, Indonesia, Brazil, and Japan, and features can change during the preview.